The Marketplace Publishing & ISV Guide is part of the partner-built Zoom plugin in Anthropic's knowledge-work-plugins GitHub repository. On OAuth scopes, the permissions an app asks for when a customer installs it, the guide advises that a Zoom Marketplace app request only the minimal set it needs. It contrasts two lists:

```javascript
// Good - specific scopes
const scopes = [
  'meeting:read',
  'meeting:write',
  'user:read'
];

// Bad - overly broad
const scopes = [
  'account:read:admin',
  'account:write:admin'
];
```

The first list is labeled good because its scopes are specific. The second is labeled bad for being overly broad.